**Q: Thinking silently vanished in my Claude Opus 4.5 tool loop after I began trimming thinking blocks from the history I send back. No error at all. What happened?**

Check the last assistant turn in your request. With extended thinking, the Claude API mode using thinking type `"enabled"` and a fixed `budget_tokens`, the final assistant turn of the request has to start with a thinking block. When it doesn't, the API serves the request with thinking off, which matches what you saw: a response arrives, but without thinking. If your trimming removed the block that opened that turn, keep it in place at the start of the turn. The general rules for thinking with tool use apply to extended thinking as well.